**Taking an inventory of hooks across a Claude Code fleet**

An organization that wants a list of the hooks active in its Claude Code sessions needs a record of what is configured, not only of what ran. The per-execution OpenTelemetry events `hook_execution_start` and `hook_execution_complete` cover runs. For the configured set, Claude Code writes one record per hook as each session starts. That record is the `claude_code.hook_registered` event, and it is the one to query when building the inventory.